To get user research synthesized with Anthropic's Design plugin, a user types a slash command and follows it with the material to analyze. The expected input is described by the argument hint "<research data, transcripts, or survey results>". The command is written `/research-synthesis $ARGUMENTS`, and it runs the plugin's research-synthesis skill from the anthropics/knowledge-work-plugins repository.